**If Claude asks to run four tools in one response, I figured my Inference hooks server gets four separate requests. Also, I'm seeing none at all. What's going on?**

Expect one verdict, not four. In Inference hooks for Claude Enterprise organizations, the `tool_call` event fires when a response from Claude contains tool calls, before any of those calls executes. Your AI security server, the HTTPS service that returns allow or deny, gives a single verdict covering every tool call in that response.

As for seeing nothing, check your settings first. The event requires two of them to be on together: **Validate tool calls** and **Check prompts and tool calls**. The second is on by default, so start by confirming the first.